When exploit windows shorten, two measurements matter most, in Anthropic's view, and they are the same two that AI automation has the greatest ability to move. For that reason the incident response recommendations in Anthropic's "Preparing your security program for AI-accelerated offense" tell security teams to put them first, instrumenting them ahead of everything else. The pair is dwell time and coverage.